When a financial firm needs to build and deploy custom applications and agents, Anthropic points to the Claude Platform and Claude Managed Agents. Work done in Excel, PowerPoint, Word, and Outlook goes to Claude for Microsoft 365, quantitative and engineering teams use Claude Code, project-level work across files and apps falls to Claude Cowork, and chat and research use Claude itself. Anthropic set out this division of products in its May 5, 2026 article "Deploying Claude across financial services."